**Data retention in Claude for Google Workspace**

Claude for Google Workspace, the beta sidebar for Google Docs, Sheets, and Slides, follows a standard retention period. Inputs and outputs are deleted from Anthropic's systems within 30 days, except in the cases described in the help article "How long do you store my organization's data?". Custom data retention settings that your organization may have set are not inherited by the extension.